# Worked Example: Planning a Potluck Dessert with Claude for Desktop

A user on a Mac has installed two Claude for Desktop extensions, "Read and Send iMessages" and "Read and Write Apple Notes". Sarah has texted asking for a dessert for about 15 people on Saturday.

**The request.** The user asks Claude to read Messages for the full context, research a dessert that is impressive, uncomplicated, travels well and can be made Friday night, and save the recipe and a shopping list grouped by store section.

**What the thread adds.** Claude finds the conversation with Sarah and picks out details the request never mentioned: a couple of vegetarians are coming, one person needs gluten-free food, and the event is a casual backyard gathering. After a web search it recommends Salted Caramel Swirl Brownies and saves a note titled "Brownies - Sarah's Party", with ingredients sorted by aisle, a step-by-step recipe and an almond flour mini-recipe for the gluten-free guest.

**The reply.** The iMessages extension sends as well as reads, so the user answers the host from the same chat:

```text
Please send Sarah a message back saying I'll bring brownies
for 15 people. Let her know I can make a small gluten-free
batch too.
```

**A change of plan.** The guest list grows, and Claude revises the saved note:

```text
Sarah just texted that it's 25 people now. Update my Notes
with 1.5x quantities for both the recipe and shopping list.
```

**At the store.** Claude wrote the note on the Mac, yet the list is on the user's phone too. That required no setup on the phone and holds as long as Messages and Notes sync over iCloud.